**The emailed link from "Download your data" in Claude**

"Download your data" doesn't hand over a file on the spot. When a Team or Enterprise member picks it while closing their personal Claude account with "Start fresh" (the option that moves no work into the organization), Anthropic emails the download link after the account closes. The link expires after 24 hours and may work only once, so download the file right away. The file holds chats, projects, and memory, but not the original uploaded files.